For a history tutoring project, Lena is building a research tool on a Model Context Protocol (MCP) server. It fetches results from Wikipedia, and the raw material then has to be condensed into a coherent report. She is deciding how the server should get that summary written.

She has two options. The first is to give the MCP server direct access to Claude, so that the server itself asks Claude to summarize the results. This works, but it adds significant complexity. The second is sampling, the MCP feature in which the server generates a prompt and in effect asks the client, "Could you call Claude for me?" The MCP client, which already has a connection to Claude, makes the call and returns the results. If Lena picks sampling, her server uses the returned text in its response.